A gap of more than about 15% between a price built from comparable jobs and the owner's rate card is the point at which Claude should speak up, naming the difference, the figure it chose and the reason for choosing it. Left unmentioned, such a mismatch can leave a business quoting two different prices in the market. The threshold is set in the pricing method of the proposal-builder skill in Anthropic's small-business plugin.